An engineer at an agency shares one workspace across several experiments and wants his chat app's left-hand list to show only its own conversations, with options to tidy them away. The assistant-ui quickstart for Claude Managed Agents, in Anthropic's claude-quickstarts repository, builds that list without a conversations table.

Its sidebar is a `RemoteThreadListAdapter`, defined in `lib/managed-agents/session-list-adapter.ts`, layered over `client.beta.sessions.list()`. The results are filtered by a `metadata` tag to the sessions this quickstart created, so sessions from other projects stay out. The thread id that assistant-ui uses and the Managed Agents session id are the same string, so no mapping is kept between them. Archive and delete live in the sidebar's dropdown and map onto `sessions.archive()` and `sessions.delete()`.